**`"decode": "jwt"` in `sandbox.credentials.files`**

On a Claude Code `mask` entry, `decode` takes the string `"jwt"`. It finds JSON Web Tokens (JWTs) in the credential file, using a built-in pattern or the entry's `extract` regular expression, and replaces each verified one with a structurally valid fake token that code can still decode. With `extract` also set, each capture is checked as a possible JWT instead of being replaced outright. If no candidate verifies, `onExtractNoMatch` governs the outcome. On macOS with filesystem isolation on, the entry becomes `deny` before `decode` runs.